**Which tab a browser action targets in the Claude beta Messages API**

The active tab is the default target when the browser toolset of the Claude beta Messages API runs `type`, `wait` or `zoom` without being told where to act. To direct one of these three tools at a particular tab, the input includes an optional field whose value is a string or null. That field is `tab_id`, shown here with a placeholder value in a `wait` input.

```json
{
  "duration": 2,
  "tab_id": "TAB_ID"
}
```